**What `region:` means on a Claude apps gateway Bedrock upstream**

*If I change `region:` on the `bedrock` upstream to an EU region, is that the whole job? I took it to mean inference stays pinned to that one region.*

`region:` in the Claude apps gateway's `gateway.yaml` is the API endpoint region. It doesn't pin cross-region inference profiles, which route across their geo: US, EU, or APAC. Changing the field alone also isn't enough for the EU. For non-US regions, add a `models:` block, the admin-curated model list, with the right per-upstream model IDs for that Amazon Bedrock upstream. The same `models:` block is needed for AWS GovCloud (US) regions and for provisioned-throughput ARNs.